A platform engineer at a pharmacy chain has cloned Anthropic's healthcare code. He is looking for agent templates and for any server code that his company would run itself.

The GitHub repository anthropics/healthcare, home of Claude for Healthcare, is laid out as follows:

```
healthcare/
├── .claude-plugin/marketplace.json
├── plugins/healthcare/        # the plugin: skills/ · agents/ · workflows/ · .mcp.json
├── servers/                   # customer-hosted MCP server source (npx/uvx runnable)
└── managed-agents/            # agent.yaml templates for the Managed Agents API
```

The templates he wants are the agent.yaml files for the Managed Agents API in `managed-agents/`. Customer-hosted MCP server source, runnable with npx or uvx, belongs in `servers/`. The README speaks in the future tense about part of that folder: servers for customer-private data, such as FHIR and claims feeds, "will live in `servers/` as runnable packages." The plugin itself is in `plugins/healthcare/`.